**I set a tool to "Needs approval," so Claude will check with me before using it in a Slack thread, right?**

Not when you set it yourself. In a Claude Tag channel thread, after you've allowed a task to use your personal connectors (the ones on your own claude.ai account), Claude goes ahead with a **Needs approval** tool, no prompt, as long as using it helps with what you requested. The safeguard is auto mode, which stops actions that look risky or that you didn't invite, for example opening a ticket you never asked for. Cowork's auto mode handles **Needs approval** in the same manner. A prompt before every use comes from a different setting: **Always ask**, applied by an Owner for the whole organization.